**Which PDF packages can I name in my prompt and know they'll import? Also curious about Office formats.**

The container used by Claude's code execution tool comes with eight PDF-related packages pre-installed: pypdf, pdfplumber, pypdfium2, pdf2image, pdfkit, tabula-py, reportlab[pycairo] and Img2pdf.

For other file formats, the sandboxed Python 3.11 environment includes openpyxl, xlsxwriter and xlrd for spreadsheets, python-docx for Word documents, python-pptx for PowerPoint decks, plus pyarrow and pillow.

Naming a package that isn't pre-installed won't work. The container has no internet access, and Claude can't download or install anything extra at runtime, so build your prompt around the libraries that are already there.